While reading a flagged message that a user sent from Claude Code, an analyst named Grace notices that the system prompt looks like filler and no thinking blocks appear. Another item has no answer at all. She asks whether the data is corrupted.

These results match how Get Review Item (`GET /v1/compliance/review/items/{item_id}`, a beta Compliance API endpoint) returns content. When `details.type` is `message`, `content` of type `create_message` holds two parts. `request` is the `POST /v1/messages` request body, and `response` is the model's `Message`. Both come without thinking blocks or unpublished fields.

For a user's message from an Anthropic app such as Claude Code, `system` is a placeholder. `response` is null when no response was stored, for example because the client disconnected. Grace can review the stored request in that case, and the tool she uses should tolerate a null `response`.